An application may need to modify files through code, run somewhere a full-featured code editor is unavailable, or offer file editing as part of its own Claude-powered features. Each of these needs points to the same Claude API feature, the built-in text editor tool. Claude already knows the tool's schema and can request views, replacements, insertions and new files, while the application supplies the code that performs them.